A platform engineer at a university has been asked to build a brand-new dashboard of Claude spending for the budget office. A colleague forwards an old snippet that calls `GET /v1/organizations/analytics/cost_report` and suggests copying it.

That snippet is the wrong starting point. The endpoint, called Get Cost Over Time, is one of the legacy Claude Enterprise usage and cost reports in the Claude API. It returns USD cost over time to Claude Enterprise organizations that use an API key with the `read:analytics` scope, but new integrations belong on the Usage and Cost Analytics API:

```
GET /v1/organizations/analytics/cost
```

The two paths look alike: the legacy one ends in `cost_report`, the recommended one in `cost`. For the colleague's existing script, Anthropic provides the guide "Migrate from the Claude Enterprise usage and cost reports."